Four tickets land on a fitness-tracker team in one week: where to keep refresh tokens, a member asking "is your app linked to my Claude account?", one leaked token, and a token refresh that worked yesterday and now fails. All four concern sign-in connections in Sign in with Claude (beta). A sign-in connection records the lasting link between an app and a user's Claude account. It matters when an app stores refresh tokens for users, helps a user check whether the app is linked, ends its access for one user, or gets an error from a previously working refresh.

Two neighboring cases belong elsewhere. An app that needs a user's details only at sign-in follows the ordinary flow for signing users in. An app that an organization linked for billing deals with managing linked customers.